**Choosing the name a device sees for a pushed folder**

To have a pushed folder arrive under a name other than the folder's own, a maker puts a `manifest.json` inside it with a `"name"` field. The Claude desktop app gives that value priority when it streams the folder to a Bluetooth LE device. Without such a field, the folder's own name is used. In the Hardware Buddy folder push protocol the chosen value travels as `char_begin.name`, in the opening command of the transfer:

```
desktop:  {"cmd":"char_begin","name":"bufo","total":184320}
```